**Q: I set `CLAUDE_CODE_DISABLE_MCP_TASK_BACKGROUND` so Claude Code would wait on long server jobs, but the call still went to the background after a couple of minutes. Bug?**

That's expected. Setting it to `1`, for example in the `env` block of `settings.json`, makes Claude wait for the result of an MCP task (a tool call running as a job on the MCP server) in an interactive terminal session:

```json
{
  "env": {
    "CLAUDE_CODE_DISABLE_MCP_TASK_BACKGROUND": "1"
  }
}
```

While automatic backgrounding is on, though, the call moves to a background task after two minutes by default. Stay in the session until the call ends, because you lose its result when you exit or background the session. To have Claude wait for every MCP tool call until it ends, set `CLAUDE_CODE_MCP_AUTO_BACKGROUND_MS` to `0` instead.